Once eval transcripts show a Claude-powered app repeating the same mistake, the tempting edit is to rephrase a nearby line of the prompt. Hill-climbing, the loop of changing the app and scoring it again, calls for something else. If a section produces the mistake, that section is rewritten. If the app lacks a rule or a capability, it is supplied. Either move is a root fix, aimed at the cause of the behavior so that the eval can register the result.